An HR specialist running a company-wide Zoom presentation spots typos in both an audience vote and the feedback questionnaire, and asks a colleague to fix them through code. In the Zoom Meetings API these are a webinar poll and a webinar survey, and their update methods differ. The inventory in the Zoom plugin of Anthropic's knowledge-work-plugins repository gives:

```
PUT   /webinars/{webinarId}/polls/{pollId}   webinarPollUpdate
PATCH /webinars/{webinarId}/survey           webinarSurveyUpdate
```

A poll is updated with PUT and needs a `pollId`, and the survey is updated with PATCH at a path with no further ID. Both of these paths also accept GET to fetch the item and DELETE to delete it. To see a webinar's polls, the colleague sends GET to `/webinars/{webinarId}/polls` (`webinarPolls`), and a POST to that same path creates a new poll (`webinarPollCreate`).